**Must I copy my uploaded dataset into each helper agent's environment?**

*In Claude Managed Agents, one agent will split my CSV files among several helpers. I'm budgeting time to provision storage for each of them.*

You can drop that step. Claude Managed Agents (beta) supports several agents inside one session: a coordinator agent hands tasks to subagents, and all of them work in the same container on the same filesystem. A CSV that sits in the session's filesystem is the same file for the coordinator and for every subagent. What the agents keep separate is conversation: each one runs in its own thread, a context-isolated event stream with its own history.